A directory group in Claude for Government is a group that the identity provider has pushed to Claude for Government over SCIM. Config values can be set for its members, in addition to values for a whole tenant or organization. To edit a group's settings, choose the group in the scope bar on the Config page; the scope bar says whose settings are being edited. A group appears there once the directory has pushed it.